For two weeks, a consultant has been growing an enormous prompt that describes her client's codebase folder by folder. She is now considering a RAG process, a retrieval step that pulls stored text into the prompt, to feed her agent even more description.

Claude Code and Computer Use take another route. Neither relies on detailed prompts or RAG processes for its knowledge of the environment. They gather context directly through tool interactions. Claude Code calls tools to read the existing files and run tests. Computer Use gets a screenshot of the interface back from each tool call.

If her goal is changing the client's code, Claude Code already reads the codebase this way. If she continues with her own agent, she can apply the same idea by supplying tools that read the system's current state, so Claude looks things up in the environment itself.